Most OAuth scopes in a role's permission list show up encoded, because scopes routinely include `:` and `/`, which fall outside `[a-zA-Z0-9_-]`. Any such character, or a collision with a reserved form, causes the server to present the value in a stable `{prefix}_{32-hex}` form, the rule that also governs `tool_name`. In the Anthropic Terraform provider (public beta), this applies to `connector_scope.scope`, the field of the `anthropic_beta_rbac_role_permissions` data source holding the OAuth scope a permission names.